The Claude Code VS Code extension chooses each new conversation's permission mode (which actions Claude takes without asking) from the first of these that applies:

1. The `claudeCode.initialPermissionMode` setting
2. The mode last picked from the mode indicator, if it was Manual, Accept edits, or Auto
3. `permissions.defaultMode` from managed settings or `~/.claude/settings.json`
4. The built-in default for your plan, provider, and organization settings

Picking Plan or Bypass permissions in the indicator affects that conversation only. Items 3 and 4 don't apply when `claudeCode.claudeProcessWrapper` is set.